**Echoing a nonce to activate MCP webhook delivery**

A webhook endpoint that receives a signed POST containing a `challenge` value is being asked whether it really wants events. In the MCP Events extension (SEP-3415, Final, created 2026-10-05), this happens before delivery begins for a combination of principal and URL that has not been verified. The nonce is short-lived and valid once. The endpoint answers with a `2xx` status and this body:

```json
{"challenge":"<nonce>"}
```

Delivery starts only after a constant-time comparison succeeds. The incoming message, `{"type":"verification","challenge":"<nonce>"}`, and its echo make up the verification handshake.